**Knowing what gets installed and where it runs**

A university librarian supports business students who study privately held firms. A professor has asked her to try a Claude add-on for that research, and she wants to know what pieces it contains and whether any of them run on her own laptop.

The add-on is the PrivCo Data plugin from the Claude marketplace, and it includes two components. One is the Privco Data MCP server, the part that supplies the tools, and its listing marks it "Runs on your computer". The other is a skill named privco-mcp-search, a set of instructions that tells Claude how to use the PrivCo MCP tools correctly.

So the answer to her second question is yes. If she adds the plugin, the Privco Data MCP server runs on her computer, and the privco-mcp-search skill comes along with it.